Once the saved portfolio exists on the analytics platform, the `/pre-meeting` skill of Claude for Financial Advisors has Claude run four reads: allocation, risk, scenario and fund health. Claude then benchmarks the risk read to the closest model that the allocation read returns. According to the skill, this step is what turns an allocation difference into its impact, because the benchmarked call returns tracking error and the active contribution behind it.